Helm might give no warning when it alters a value such as an unquoted `0123` on its way to a self-hosted Claude Managed Agents server, and the same mistake can also prevent startup. Writing `"0123"` with quotes keeps it as text, and the rule extends to any text that looks like a number or a boolean. It applies on Kubernetes to what you type in your values file under the server Helm chart's `server.config` value, which serves as the server's settings file.